A long conversation, a pasted document, and a context window packed to the brim share one weakness: material in the middle tends to be lost by large language models. Supplying still more text does not repair this. For someone prompting Claude, the remedy is smarter structure, meaning attention to what is included, where it sits, and what is left out. The problem common to all three situations is known as context degradation.